**Q: A friend at another company says her whole team works out of one Claude project. Can anyone share projects like that?**

Project sharing and collaboration are features of Claude for Work, which means the Team and Enterprise plans. On those plans you can share a project with teammates so that everyone benefits from the same context, the same instructions and the knowledge the project has accumulated.

In practice, one person can upload the reference documents and write the project instructions, and colleagues then chat with Claude from that common foundation. What each person may change depends on their permission level: Can view, Can edit or Owner.